**Finishing every read: the turn rule in the alts-brief skill**

The alts-brief skill in Anthropic's Claude for Financial Advisors plugin (GitHub repository anthropics/claude-for-financial-advisors) prepares an alternative-investments brief before a client review. It gathers data through reads. A read is a query of one platform, such as iCapital or Addepar, dispatched to the `claude-for-financial-advisors:source-extract` subagent, which returns a filled schema block.

The skill instructs Claude to complete all reads inside the current turn: "a slower brief is the fallback, a half-built one never is." When a dispatch fails to deliver, Claude does the read inline, calling the same platform with the tools it found for it and the same schema. Four events permit this. The dispatch errored, it was refused because the concurrent-subagent limit was reached, it returned `CANNOT CALL`, or it had not come back by the time Claude would otherwise end its turn. All four are things a dispatch did, so a platform that was never dispatched has nothing to finish. Claude may not read it inline instead of its dispatch, before its dispatch, or to check a client's name. An inline result enters the brief exactly as a returned block would.

Two situations do not count as outstanding reads. One is a Step 2 (liquid book) read still waiting for the advisor to name the book of record, since it has not been dispatched. The other is an `IDENTITY MISMATCH` return, which is a question for the advisor. The subagent never resolves which household is meant, so the main session presents the candidates, confirms the right one and re-dispatches. That confirmation step aside, the skill states that no failure is fixed by sending the same read again.